# Decision Guide: Which Current Claude Model Should Replace Claude Fable 5?

Four current models match the 1M-token context window and 128K max output of Claude Fable 5. The choice among them turns on price, knowledge cutoff, thinking and default effort. Prices below are input / output per million tokens, and Claude Fable 5 itself costs $10 / $50 with a January 2026 reliable knowledge cutoff.

**If you want the same thinking and effort settings,** look at Claude Fable 5.2. Like Claude Fable 5, it keeps adaptive thinking always on and defaults to `high` effort on the Claude API. It costs less, at $8 / $40, and its reliable knowledge extends to June 2026.

**If recent knowledge matters most,** consider Claude Opus 5.6 at $4 / $20 or Claude Sonnet 5.6 at $2 / $10. Each has an October 2026 reliable knowledge cutoff, the latest of this group, and always-on adaptive thinking. Their default effort is `medium`.

**If the lowest listed price decides,** Claude Haiku 5.5 starts from $0.10 / $0.50. Its reliable knowledge cutoff is June 2026 and its default effort is `medium`. Thinking on Claude Haiku 5.5 is listed simply as adaptive, without the "always on" label of the other four models.

## Reading the thinking terms

Adaptive thinking means that the model settles on how much thinking to do, with the effort parameter as the steering control. Extended thinking names the manual `budget_tokens` mode found on earlier models.

An application that never sets effort gets `high` on Claude Fable 5. After a switch to Claude Opus 5.6, Claude Sonnet 5.6 or Claude Haiku 5.5, the same application would get `medium` on the Claude API.